Every weekend, a podcast network summarizes its week of transcripts with Claude Sonnet 4.6, and the finance team asks the developer what the job costs and whether it can shrink. A typical run reads 10 million tokens and writes 2 million.

Claude Sonnet 4.6 is priced at $3 per million input tokens and $15 per million output tokens (written as $3 / MTok and $15 / MTok). At those base rates the run costs $30 for input plus $30 for output, or $60. Sending the same work through the Batch API takes 50% off both input and output, which makes the effective rates $1.50 and $7.50 per million tokens and brings the run to $30. Because an output token costs five times as much as an input token on Claude Sonnet 4.6, the much shorter summaries account for half of the bill either way.